**Q: I'd like a different diff view in Claude Code. Am I stuck with the built-in one?**

You have options, because the built-in `/diff` feature now ships as a mod, one of the small TypeScript functions that change how Claude Code works. You can turn it off in `/plugin`, or you can replace it with your own version. It is one of some built-in Claude Code features that are delivered as mods. In its October 1, 2026 announcement, Anthropic said it plans to move more built-in features to mods over time, so that users can pare Claude Code down to a small core and add back only the parts they want.